**While I'm running `helm upgrade` for the CA swap, I thought I'd use whatever chart is newest and lean on rollback as my safety net. Fine?**

Neither part matches the procedure. For a Claude Enterprise MCP tunnel with your own certificate authority (CA), once `certificates.caSecret` names the new CA's Secret, you rerun setup at the chart version and digest from your records:

```bash
helm upgrade mcp-tunnel \
  oci://us-docker.pkg.dev/anthropic-public-registry/charts/tunnel:<chart-version>@<chart-digest> \
  -n mcp-tunnel \
  -f values.yaml \
  --set setup.force=true
```

`setup.force=true` makes setup run. This step puts the new certificate in service, and `helm rollback` doesn't undo that. Returning to the old CA is a separate procedure that reruns setup with it. On Argo CD, skip the command: run one full sync with `setup.skip: false`, then set the value back to `true`.